`claude-sonnet-4-6` as executor, the model that carries out the task, works with 17 advisors in the beta advisor tool of the Claude Messages API. Six are Mythos and Fable models (5.2, 5.1 and 5 of each), six are Opus (5.6, 5.5, 5, 4.8, 4.7 and 4.6), four are Sonnet (5.6, 5.5, 5 and Claude Sonnet 4.6 itself), and one is Haiku 5.5. The advisor, which provides strategic guidance mid-generation, is named in the `model` field of the `advisor_20260301` tool definition.